**Q: Does Claude Code's auto mode do less damage than approving commands by hand in real sessions, or only in lab tests?**

Anthropic has real-usage data pointing that way. It examined Claude Code sessions that its safety pipeline had flagged for review from May to June 2026, drawn only from accounts opted in to data use for training and analysis, and graded harm severity on a 0–10 scale. Among those flagged sessions, manually approved ones contained serious unintended harm more than twice as often as sessions in auto mode, where a classifier reviews each tool call. At production-level severity (7+), 6.3% of manually approved sessions contained a harmful action the user hadn't explicitly asked for, against 2.4% of auto mode sessions. The gap held at every severity level tested.